The Python backend of a hotel concierge chatbot generates its own random tag for each call to Claude. Those tags mean nothing to AWS or Anthropic support. The chatbot runs on Claude Platform on AWS, whose responses include two request IDs as headers, and the developer needs to read them.

In the Python SDK, the `AnthropicAWS` client (in beta) exposes headers through `with_raw_response`:

```python
from anthropic import AnthropicAWS

client = AnthropicAWS()

response = client.messages.with_raw_response.create(
    model="claude-opus-5-6",
    max_tokens=1024,
    messages=[{"role": "user", "content": "Hello!"}],
)

print(response.headers.get("x-amzn-requestid"))  # AWS request ID
print(response.headers.get("request-id"))  # Anthropic request ID

message = response.parse()
print(message.content)
```

The call to `claude-opus-5-6` returns a raw response object. Its `headers.get` method reads each ID, and `response.parse()` yields the message itself. The first ID is indexed in AWS CloudTrail and suits AWS support, while the second is for Anthropic support.